**From a one-line prompt to a `.pptx` file**

Three slides on a topic can be requested in a plain user message, provided that the Python SDK call also supplies a skill and a way to execute it.

```python
client.messages.create(
    model="claude-opus-5-6",
    max_tokens=16000,
    container={"skills": [{"type": "anthropic", "skill_id": "pptx", "version": "latest"}]},
    tools=[{"type": "code_execution_20260521", "name": "code_execution"}],
    messages=[{"role": "user", "content": "Create a 3-slide presentation on X"}],
)
```

The presentation is written inside the container, and the response includes its file ID. This Messages API pattern pairs Claude Opus 5.6 and the code execution tool with the `pptx` Agent Skill.